**Q: I was under the impression MCP input schemas only understand `properties` and `required`. I've got shared definitions and some conditional rules I'd love to reuse. Do I have to flatten everything?**

You don't. In the Model Context Protocol (MCP) 2026-07-28 schema, a `Tool`'s `inputSchema` needs `type: "object"` at the root, and any JSON Schema 2020-12 keyword may sit next to it. That covers:

- composition: `oneOf`, `anyOf`, `allOf`, `not`
- conditionals: `if`/`then`/`else`
- references: `$ref`, `$defs`, `$anchor`
- any other standard validation or annotation keyword

Your shared definitions can live in `$defs` and be pulled in with `$ref`. One caution applies to composition keywords: declare `properties` at the schema root and limit the branches to presence assertions such as `required`.